`best` is a Claude Code model alias that uses the same model as the `opus` alias. It has worked that way since v2.1.321. In versions before that release, `best` pointed to whichever model the `fable` alias resolved to, where Fable was available. On v2.1.321 or later, choosing `best` and choosing `opus` give the same model version.